**Starting my first tool-using Claude app. Must I code the whole call-tool, catch-error, send-result cycle from scratch?**

No. The Claude SDK includes a tool runner abstraction that handles three things automatically: the agentic loop, error wrapping, and type safety. The agentic loop is the cycle you described: Claude responds with `stop_reason` of `tool_use` and one or more `tool_use` blocks, the tools run, and matching `tool_result` blocks go back in the next user message.

Writing that loop yourself against the Messages API remains an option. In that case the formatting rules are yours to follow: one `tool_result` per `tool_use` block, matched by `tool_use_id`, all in one user message, with `is_error: true` on any call that failed or wasn't run.